Members can be waiting on a directory connector for which their Claude Enterprise organization already has a Connector. Answering them does not produce a second one: the waiting members are approved against the existing Connector and nothing is created. That is how Approve Connector Request, `POST /v1/organizations/connector_requests/{directory_connector_id}/approve` in the beta Connectors API, handles this case.